A staff trainer at a logistics company, Tobias, took scattered notes while studying Teaching AI Fluency on Claude Academy. He has one free evening to review and cannot reread everything, so he needs to know which material the closing test returns to.

The final quiz of Teaching AI Fluency revisits three areas of the course:

- how to teach the 4Ds
- the two loops, named Delegation-Diligence and Description-Discernment
- the course's assessment and assignment strategies

Tobias can sort his notes into those three piles and review each one. His pages on designing assignments and assessing learners belong in the review just as much as his pages on the 4Ds and the loops, because the quiz covers them too. The quiz spreads this material over 12 questions, and he needs a score of 80% or higher to pass.